A later `compaction` block is what releases messages you kept because an async tool call was running at an earlier one. In Claude API threshold compaction (beta, `compact_20260112` edit), two conditions must hold for the later block: it has a summary, and no call was running at it. Then all messages before that block can be dropped. Note the side effect: if any `tool_addition` or `tool_removal` block sits among the dropped messages, removing them undoes it.